**Code review: a repository resource for a Claude Managed Agents session (Python)**

A teammate submitted this call, written against the Managed Agents beta in the Python SDK, to mount a private repository on its `main` branch:

```python
session = client.beta.sessions.create(
    agent=agent.id,
    environment_id=environment.id,
    resources=[
        {
            "type": "github_repository",
            "url": "https://github.com/org/repo.git",
            "authorization_token": "ghp_your_github_token",
        },
    ],
)
```

**Blocking: the URL.** The `.git` suffix causes an `invalid_request_error`. The accepted pattern is the plain HTTPS address, `https://github.com/<owner>/<repo>`. Switching to an SSH URL would be rejected in the same way.

**Suggestion: state the branch.** With no `checkout`, the repository's default branch is used. To get `main` regardless of that default, name it explicitly.

**Fine as written: no `mount_path`.** The field is optional, and the clone lands in `/workspace/<repo-name>`, here `/workspace/repo`. A custom value names a directory under `/workspace`. In Java and PHP the field is `mountPath`, and in C# and Go it is `MountPath`.

**Question: how broad is the token?** Cloning a private repository requires the `repo` scope, as does creating pull requests. Please use a fine-grained personal access token with only the needed permissions rather than one with broad account access.

The revised version:

```python
session = client.beta.sessions.create(
    agent=agent.id,
    environment_id=environment.id,
    resources=[
        {
            "type": "github_repository",
            "url": "https://github.com/org/repo",
            "checkout": {"type": "branch", "name": "main"},
            "authorization_token": "ghp_your_github_token",
        },
    ],
)
```

Only `type` and `url` were strictly required in this resource; the token is present because the repository is private.